Diff tags in a measured Claude API latency search are derived from the status that each change holds in the options table, the row-per-lever summary of the search. The mapping is:

| Status | Tag once the change has met the eval | Tag before that |
|---|---|---|
| kept | *measured* | *quality not checked* |
| dropped | *measured* | *quality not checked* |
| can't tell | *measured* | *quality not checked* |

A change whose status is "not tried" takes the tag *proposed*.